Claude Skills package a process once so that it can be activated quickly in any Claude conversation. In visual design, this removes a recurring cost. Claude can generate great designs when it receives clear instructions and examples, but getting high-quality results routinely often takes detailed prompting and iterative refinement, which consume time and context. A design Skill holds those instructions, frameworks and standards, so the user doesn't rebuild them for each presentation, dashboard or report. Code execution and file creation must be turned on for Claude to create and use Skills.